**Decision guide: changing what the daily-brief agent does**

The daily-brief quickstart (`managed-agents/daily-brief` in `anthropics/claude-quickstarts`) runs a scheduled agent on Claude Managed Agents that posts a weekday brief to Slack. Its example preferences file has nine headings: Reader, Destination, Sources, Length, Mentions, Retired topics, Exclusions, Temporary rules and Stop condition. Choosing where to make a change depends on what you want and for how long.

**Do you want a change that expires?** Add a line under Temporary rules. The format is the word `until`, a date, a colon and the rule. The template gives this pattern:

```
until 2026-10-01: <rule>
```

Once the date has passed, the agent drops the rule.

**Do you want a lasting change?** Edit the heading that covers it. Channels and repositories to read belong under Sources, the posting channel under Destination, the size of the brief under Length, and things to skip under Exclusions.

**Do you want the agent to stop?** Go to Stop condition. Its line tells the agent to keep running until that line says `STOP`, so write `STOP` there.

**Which tool makes the edit?** There are two routes: the Console, or the script `scripts/seed-preferences.sh`. The agent is not a third route, since it cannot edit the file.

**When does the edit take effect?** On the next run. The agent reads the preferences file each time a run starts, which applies equally to a new temporary rule, a changed channel list and a stop instruction.